**Telling the workers where Docker's socket lives**

A developer making a subtitle-timing helper gets polite replies from the agent, but nothing it tries to run ever completes. The developer considers reinstalling Docker, when one setting may be all that is needed.

In the development Docker Compose stack of self-hosted Claude Managed Agents, workers run each session's tools in a sandbox container, and they need the Docker daemon's socket. Start with their log:

```bash
docker compose logs sandbox
```

A worker that can't reach the socket exits with a message that names `CMA_DOCKER_SOCKET`. That variable holds the socket's path. Set it in `.env` to the path that your daemon uses:

```text
CMA_DOCKER_SOCKET=<your daemon's socket path>
```

Afterwards, run `docker compose up -d` again. Do it in the terminal kept for `docker compose`, not the one whose variables point the `ant` CLI at the server.